Priya runs marketing at a furniture company. She has just spent an hour turning pitch decks and call transcripts into a written description of how her brand sounds, and she wants to know where the result ends up on disk.

She used the guideline-generation skill, part of Tribe AI's Brand Voice plugin in Anthropic's knowledge-work-plugins GitHub repository. This skill builds brand voice guidelines from documents, transcripts, discovery reports or direct input. Step 8 of its generation workflow, titled "Save for Future Sessions", sets the default location:

```
.claude/brand-voice-guidelines.md
```

That path sits inside the user's working folder. Saving the guidelines there lets them outlast the conversation that produced them. To read the file, Priya opens the `.claude` directory in her working folder and looks for `brand-voice-guidelines.md`.